**Q: New to this. My Managed Agents coordinator already hands work to specialists. Do I have to give those up if I want it to ask a smarter model for advice?**

You can have both. In Claude Managed Agents (beta header `managed-agents-2026-04-01`), the advisor entry goes in the same `multiagent.agents` array as ordinary roster members. A coordinator can therefore delegate tasks to specialist agents and consult a stronger model within one session. Add `{"type": "advisor", "model": ...}` next to your specialist entries, and the coordinator's primary thread gets an `advisor` tool that it can call mid-turn. The server enforces a few rules at save time. A roster holds at most one advisor entry, no specialist can use the name `anthropic.advisor`, and the platform must allow the pairing of the agent's model with the advisor model. An ineligible pairing returns a 400 on `agents.create`.